**Design note: sizing a large document review as workflow runs**

This note plans a review of many documents with dynamic workflows in Claude Managed Agents (beta, header `managed-agents-2026-04-01`). The agent writes a workflow, a program that runs other agents in session threads, and the server executes it as a workflow run. Several limits shape the plan.

**Concurrency.** One run can have 64 threads working at the same time. At that number it waits for a thread to finish before creating another. The API doesn't guarantee the figure, so the schedule should not depend on exactly 64.

**Total agents.** A workflow can start 1,000 agents across the run's whole life. A request for one more is not queued: the server starts nothing further and the run ends with `thread_limit_error`. Retries of failed agents can land on new threads, so seeing more than 1,000 threads for a run is possible.

**Splitting the job.** A session can start any number of runs over its life, but only 10 can be open at once by default, counting idle ones. Beyond that the server refuses the start, the agent's tool call gets an error, and the client receives a `workflow_run.error` with `error.type` set to `max_workflow_runs_error`.

**No hierarchy of runs.** The agent on the session's primary thread is the only one that starts runs. An agent inside a run's thread can't launch its own, so a tree of nested runs is not an option.

**Child threads.** The session's child-thread limit does not apply to a run's threads.

**Model capacity.** The threads' model requests share the organization's Messages API rate limits with other traffic, per model used. We either reserve room for the run or request higher limits.